# Decision guide: will this Claude Code task finish with nobody watching?

Some Claude Code sessions have no person available to answer a permission prompt. Version 2.1.327 (November 17, 2026) changed what several actions do in that situation, which affects whether to run a task attended or unattended.

| The task involves | Behavior introduced in 2.1.327 |
|---|---|
| Removing a worktree that may hold unsaved work | `ExitWorktree` asks first. |
| A subagent resumed by a sibling's message | It follows the session's permission settings. |
| A new artifact, where the organization requires approval of each one | A session with nobody to ask refuses at once. |
| Uploading credential files with Claude in Chrome | Some uploads are refused. |

**Worktree cleanup.** With nobody to answer, or in don't-ask mode, the removal is refused. It can proceed unattended only if an allow rule, auto mode or bypass permissions mode allows it.

**Cooperating subagents.** A subagent that a sibling's message resumes may ask, or be refused where nobody can answer. Separately, a subagent launched without a model keeps the model it started on when resumed, even after `/model`.

**Artifacts.** In organizations that require approval of each new artifact, the unattended refusal comes with no permission prompt, so run such a task attended. In those organizations, an artifact that only a plugin created or allowed can also be refused. Wherever settings turn Artifacts off, the Artifact tool refuses calls, and sessions already running are included.

**Browser uploads.** For the credential files that Claude in Chrome refuses, the user has to attach them to the page personally.